**Three supporting files, each a single hop away**

Basic usage stays in the main file, and advanced features, the API reference and examples each get their own link from it. In an Agent Skill, that main file is `SKILL.md`. Compare a layout in which `SKILL.md` refers to `advanced.md` and `advanced.md` refers onward to `details.md` for the actual content: that version is nested too deeply. The structure shown here is the preferred one, described as one level deep.

```markdown
# SKILL.md

**Basic usage**: [instructions in SKILL.md]
**Advanced features**: See [advanced.md](advanced.md)
**API reference**: See [reference.md](reference.md)
**Examples**: See [examples.md](examples.md)
```